**What it takes to fulfill "remind me in a week"**

A request phrased as "remind me in a week" contains no exact time, so one has to be calculated before any reminder can be created. Claude can do both parts in a Claude API application when the developer has provided custom tools, which are developer-built capabilities Claude calls, and Claude uses them in combination. In Claude Academy's "Building with the Claude API" course, the set that makes this possible consists of a tool for getting the current date time, one for adding a duration to a date time, and one for setting a reminder.